# Migration Notes: Replacing Homegrown Agent Tools with Claude Managed Agents

Teams that wrote their own agent loop on the Messages API usually wrote their own tool handlers as well. Claude Managed Agents, a managed harness for running Claude as an autonomous agent, ships built-in counterparts for the common ones.

| Handler you maintain today | Built-in counterpart |
| --- | --- |
| Shell command runner | Bash, which runs shell commands in the sandbox |
| File reader, writer, or patcher | The read, write, and edit file operations |
| File finder and text searcher | The glob and grep file operations |
| Search wrapper or URL downloader | Web search and fetch |
| Adapter for an outside tool provider | MCP servers |

Bash and the file operations act inside the sandbox, which is either an Anthropic-managed cloud sandbox or one hosted on your own infrastructure. Web search, fetch, and MCP servers are how the agent reaches outward.

**Domain filters carry over.** If your downloader only accepted certain hosts, express that as an allowlist of domains on web search and fetch. If it rejected a few hosts, use a blocklist. An agent with no such rule can skip the restriction, since it is optional.

**Check the platform.** Managed Agents runs on the Claude API, Amazon Bedrock, Claude Platform on AWS, and Claude Models on Google Cloud (Anthropic managed). All four list it as beta for every model. On the three cloud platforms, some features and session behavior differ from the Claude API.

**Keep preview features out of the first milestone unless you have access.** MCP tunnels and dreaming belong to a research preview more limited than the beta. To enable either one, request access at https://claude.com/form/claude-managed-agents.